Entering 72 as the deadline for a downloaded Claude Desktop update is not the same as leaving the deadline blank. Blank gives a 72-hour default followed by a wait for 10 idle minutes, plus up to 72 hours on macOS while the keychain is locked. An explicit value from 1 to 72 restarts the app at the deadline, active user or not. This deadline works only with auto-updates enabled, and in third-party (3P) managed configuration it is the key `autoUpdaterEnforcementHours`, supported from version 1.2581.0.